The Claude Tag API supports keeping a version-controlled list of the GitHub repositories that Claude can use from Slack and pushing it to a Bundle, the object that grants that access. It offers no lock on the Bundle's two lists, so the stored list can't become the only source of changes. People can edit the lists in claude.ai, and the later change wins. An update also removes every repository left out of a list that it sends, including one added in claude.ai after the list was read. The API is a beta for Claude Enterprise organizations only.